`mcp_servers` and `container` must appear on every request of a message thread that uses them. A message thread is a beta feature of the Claude Messages API that stores the conversation server-side for a short time, but it does not store MCP server URLs, MCP tokens or the container `id`. Continue requests therefore repeat these fields. The `mcp_servers` value has to stay the same throughout the thread, with one allowance: each server's authorization token may differ from turn to turn.